"DLL not found" is a runtime error in Zoom Video SDK for Windows applications, and it means that the SDK's DLLs are absent from the directory that holds the executable. The Zoom plugin's troubleshooting guide in anthropics/knowledge-work-plugins fixes it by copying all DLLs from `SDK\bin\` to the output directory. A post-build event can perform the copy:

```cmd
xcopy /Y /D "$(SolutionDir)SDK\bin\*.*" "$(OutDir)"
```